A warehouse software developer wants three treatments for her agent's tools: permit the stock lookup, forbid the delete tool, and ask about reorders. Her draft stores a true/false flag per tool, which leaves no room for the third case.

The TypeScript Claude Agent SDK expresses this with two types. `PermissionBehavior` has three values, and `PermissionRuleValue` names the tool that a rule concerns:

```typescript
type PermissionBehavior = "allow" | "deny" | "ask";

type PermissionRuleValue = {
  toolName: string;
  ruleContent?: string;
};
```

`toolName` is required, while the `ruleContent` string can be left out. The behavior is not part of the rule value. It sits beside the `rules` array in a `PermissionUpdate`, the SDK's type for permission-updating operations:

```typescript
const askFirst: PermissionUpdate = {
  type: "addRules",
  rules: [{ toolName: "mcp__stock__reorder" }],
  behavior: "ask",
  destination: "session",
};
```

She writes one such update per behavior.